An existing user of the Anthropic Terraform provider may meet a breaking change as an error at validate or plan, an error decoding state, a `# forces replacement` marker, a plan that is never clean, or a change that happens silently at apply. Reviewers are told to describe the break in these Terraform terms when they write a finding. The list of symptoms appears in REVIEW.md, the pull request review instructions of anthropics/terraform-provider-anthropic.